Low latency and low price are the needs that point a Claude Platform developer toward the Haiku line. Prototypes, cost-sensitive implementations and straightforward high-volume tasks suit an efficiency-first start, which means beginning with a faster, cheaper model and upgrading only for specific capability gaps. The newest Haiku release brings new features, but it also differs in behavior and includes breaking changes, so it deserves testing with real prompts and data. That latest Haiku model is Claude Haiku 5.5.